**Resending a create when the header says not to retry**

*The recovery step for a failed Create a plugin call in Claude Platform's Plugins API is to send it again, but my failure came back with `x-should-retry: false`. Those two seem to contradict each other.*

They fit together. On a failed upload whose outcome is uncertain, `x-should-retry: false` warns only against repeating the request without a check. For Create a plugin, the resend is itself the check, because a marketplace normally holds one plugin per name and the response shows whether yours exists. Go ahead with it. The Create a version check also still applies under that header: list the plugin's versions, compare them with the `latest_version_id` recorded before the upload, and upload again only if none of the newer versions is yours. Use backoff between uploads.